**Q: My usual move when Terraform can't find something is `terraform state rm` and carry on. Should I do that for `Cannot tell whether the resource exists` with Claude Managed Agents on Bedrock?**

Hold off on it. This error from the Anthropic Terraform provider (`platform = "bedrock"`) doesn't say the resource is gone. It appears on reads or deletes when your AWS account lacks Claude Managed Agents in the configured region, or when the configured Amazon Bedrock project doesn't exist, and the resource stays in state.

Start with two arguments in the provider block. Confirm that `aws_region` is a region where your account has Claude Managed Agents. Confirm that `workspace_id` names a real project, either `default` or an ID starting with `proj_`. Then run the same command again. Use `terraform state rm` only if the resource is gone.